The help desk for an accounting app started with six ticket categories and now has 34. Its developer keeps one prompt for the Claude API, and each new category adds more sample tickets, so the prompt has become a sprawling file that nobody wants to edit.

This growth is expected: as the number of classes rises, so does the number of examples required, which can make a single prompt unwieldy. For ticket routing with 20 or more intent categories, consider a hierarchical classification system that uses a mixture of classifiers. The developer arranges the 34 categories as a tree and creates a Claude classifier at every level. A top-level classifier picks a broad group, and that group's sub-classifier refines the choice using its own prompt. Multiple classifiers can add latency, so Anthropic recommends the fastest model, Haiku, for this approach.